To locate a plant's profile and any rate, the Claude for Manufacturing plugin has a shared script, `plant_setup.py`, with a `find` command:

```
python3 -I <this skill's folder>/../../shared/scripts/plant_setup.py find
```

Claude runs it while staying in the task's own folder; a `cd` into the plugin is ruled out. Next comes the `setup_page_first` step, after which the profile is read from `profile_path` and any rate from `rates_path`. The `custom-connector` skill prescribes this as the first thing it does when gathering inputs.